# Troubleshooting: rejected requests to `/v1/organizations/analytics/users`

These entries cover List User Activity in the Claude API's beta organization analytics, available to Claude Enterprise organizations with a `read:analytics` key.

**Today's `date` fails.** Activity data typically trails by one day, and the exact lag depends on the query. The error message names the latest available day, so retry with that value. `date` is a UTC day in YYYY-MM-DD form and cannot precede 2026-01-01.

**Numbers changed on a re-fetch.** Recent days can be revised by a few percent over the following days, which is expected.

**400 on `filter[]`.** Only `project_id`, `rbac_group_id` and `user_id` are accepted as dimensions, written as `dimension:value`. The list is capped at 100 entries. If the request succeeds but returns fewer rows than expected, remember that different dimensions are ANDed, while repeats of one dimension are ORed.

**400 on `order_by`.** The value is not a supported sort field. Valid choices are `email_address` (the default), `last_activity_date`, `web_search_count`, and specific metrics under `chat_metrics`, `claude_code_metrics.core_metrics`, `cowork_metrics`, `design_metrics`, `office_metrics` (excel, outlook, powerpoint, word) and `chat_cowork_unified_metrics`. A request with `group_by[]` also returns 400 if it sends `order_by=email_address`, or `order` without `order_by`.

**A listed sort field still does not work.** Three conditions apply:

- `last_activity_date` works only in a range request with `starting_date`.
- The `chat_cowork_unified_metrics` fields work only where Chat and Cowork unified is available.
- With a `project_id` filter, the supported metrics shrink to `chat_metrics.message_count`, `chat_cowork_unified_metrics.chat.message_count` and `last_activity_date`.

A valid use of the first:

```http
GET /v1/organizations/analytics/users?starting_date=2026-03-01&order_by=last_activity_date
```